**Q: I heard that jobs written with Braintrust's AI description tool pull in about a quarter more applicants. Is that right?**

Yes, according to Anthropic's case study of Braintrust, the AI-powered recruiting platform. At the time of the case study, 50% of Braintrust's clients were using its Claude-powered job description generator, and those jobs got 25% more applicants. Elena Luneva, Braintrust's Chief Product Officer, gave both figures along with her explanation for the increase: "50% of clients are already using the job description generator. Those jobs now get 25% more applicants because the descriptions are richer."